**Is the secret-encryption step different on ARM?**

*We run self-hosted Claude Managed Agents with Docker Compose on aarch64 and need to encrypt the secrets that are still unencrypted before redeploying the old release.*

Only the binary's path differs. The `cma-server` binary sits under `linux_arm64` for aarch64 and `linux_amd64` for x86_64, and this script picks the right one from `uname -m`. Run it in the new Compose directory, not the old one:

```bash
docker compose up --build -d cma-server
docker compose exec cma-server sh -ec '
  case "$(uname -m)" in x86_64) plat=linux_amd64 ;; aarch64) plat=linux_arm64 ;; esac
  exec "/opt/cma-server/bin/$plat/cma-server" reseal -config /etc/cma-server/config.yaml'
```

The first command starts the new release's server. The second runs `reseal` inside that container, which encrypts the remaining secrets. This matters because a server with an encryption key can't use unencrypted secrets.